Deployment is finished at an architecture firm, and the engineer who ran Helm is drafting a message to the office manager who holds the Owner role. His draft says only "tunnel's up, please add the drawings register to Claude." She'll be stuck as soon as the form asks for details.

For a Claude Enterprise MCP tunnel, the work is divided. The engineer deploys the tunnel stack, and an Owner (Owner or Primary Owner) adds each custom connector in claude.ai. The handover message needs three items:

- The connector URL, made of the route name, tunnel domain and server path, such as `https://docs.abc123.tunnel.anthropic.com/mcp`
- The authentication settings to choose
- The OAuth client ID, if there is one

With those, the Owner goes to **Organization settings > Connectors** and adds the custom connector. A firm with several MCP servers sends one such set per server, because each server needs one connector.